**Two uses of the `is_error` flag**

`is_error`, set to `true` on a `tool_result` block, tells Claude that a tool call failed. The Claude Messages API flag serves in two situations. In the first, a client tool (one that your own code runs) throws an error during execution. In the second, your code finds the call itself invalid, for example because a required parameter is missing.

```json
{
  "type": "tool_result",
  "tool_use_id": "toolu_01A09q90qw90lq917835lq9",
  "content": "Missing required parameter: location",
  "is_error": true
}
```